**No Kubernetes, no Compose: we start the self-hosted Managed Agents servers ourselves. The startup log has `the database has not applied`. What's our path?**

Run the migration yourself, and then restart the servers:

```
cma-server migrate
```

That log text tells you that the migration for the risk detection tables needs another run, and it explains why risk detection isn't in the console.

The other deployment types reach the same result differently. On Kubernetes, applying the change runs the migration. On Docker Compose, it takes two commands in this order:

```
docker compose up -d
docker compose restart cma-server
```

Compose users should run `up` only in a terminal with no `ANTHROPIC_`, `CMA_`, `SSL_CERT_`, or proxy variables set, and with the `COMPOSE_FILE` value or `-f` options that started the stack.